The server-side loop is the cycle that Anthropic's infrastructure runs for the Claude API's server-executed tools: `web_search`, `web_fetch`, `code_execution` and `tool_search`. Within it, Claude issues a search, reads what came back, decides whether another search is needed, and repeats until it has enough to answer. The calling application takes no part in these steps, so one request can cover several searches or code executions. The loop can still return early: it pauses at its iteration limit, and it hands control back when Claude calls a client tool in the same parallel group.